Attendance is polite but nobody speaks anymore at a marketing-tools team's end-of-sprint look-back. The last one produced eleven to-dos, none were revisited, and one colleague was singled out for a missed deadline. The scrum master wants to know what went wrong.

The stakeholder-update skill in Anthropic's product-management plugin has facilitation tips for this meeting, which it calls a retrospective. It says to focus on systems and processes, not individuals. It limits action items to 1-3, warning, "More than that and nothing changes." It advises following up on action items from previous retrospectives, because people stop engaging if follow-up never happens. It also suggests varying the format occasionally to prevent staleness. For this team, that means opening with the old to-dos and leaving with no more than three new ones.